A freelance illustrator named Tobias is holding a long client agreement and cannot tell which paragraphs are routine and which could hurt him. He wants the risky parts sorted from the rest, and he wants somewhere to turn if the problems are beyond him.

Sorting of this kind is what the LegalZoom plugin for Claude provides. It performs contract review with automated risk assessment, identifying critical clauses and potential issues using a RED/YELLOW/GREEN risk framework. Tobias pastes or attaches the agreement and types `/review-contract` to receive that assessment. When professional expertise is needed, the plugin connects him to LegalZoom's network of licensed attorneys; that connection runs through the attorney-assist skill and requires a LegalZoom Business Attorney Plan. The automated analysis comes with disclaimers that it is not legal advice.